**PDF layout in applying-brand-guidelines**

`applying-brand-guidelines`, an example skill in Anthropic's claude-cookbooks repository, fixes the page layout of PDF documents for its sample company, Acme Corporation. The header places the company logo on the left, the document title in the center and the page number on the right. The footer places the copyright notice on the left, the date in the center and the classification on the right. Margins are 1 inch on all sides, line spacing is 1.15, and paragraphs are followed by 12pt of space.